**Will the nightly certificate check break tomorrow?**

Every night, a job that Adaeze maintains for a publishing house fetches a tunnel certificate's record and writes its expiry date to a spreadsheet. A colleague tells her the call it makes has been marked deprecated, and she wonders whether she must rewrite it this afternoon.

Her job uses Get Tunnel Certificate in the Claude Admin API (`GET /v1/organizations/tunnels/{tunnel_id}/certificates/{certificate_id}`), a beta endpoint for MCP tunnels. As an existing integration, it continues to work with the `mcp-tunnels-2026-05-19` value in the `anthropic-beta` header and the `org:manage_tunnels` scope.

That holds only during the migration window. Afterwards the endpoint will be removed, so the rewrite needs a place on her schedule. The replacement is `/v1/tunnels` on the Claude API, called with the `anthropic-beta: mcp-tunnels-2026-06-22` header and a WIF token carrying the `workspace:manage_tunnels` scope.